**Q: I'm reading a deployment with the Anthropic Terraform provider, and its first user message has an image embedded inline. Which fields describe that image?**

A: In the `anthropic_beta_deployment` data source of the Anthropic Terraform provider (`anthropics/anthropic`), an inline image in an initial user message appears under `initial_events.user_message.content.image.source.base64`. Initial events are the events sent to each session immediately after it is created. The base64 source has two attributes, both read-only Strings:

- `data` holds the base64-encoded image data.
- `media_type` gives the image's MIME type, for example "image/png", "image/jpeg", "image/gif" or "image/webp".

The provider is in public beta, so breaking changes may require updates to your configuration.